An esports league is closing down last season's bracket assistant. For the handover notes, the organizer wants a dated list of its revisions and the moment it was retired, all in one timestamp format. Claude Managed Agents supplies both through the Ruby SDK's `client.beta.agents` namespace.

```ruby
client.beta.agents.versions.list(agent.id).auto_paging_each do |version|
  puts "Version #{version.version}: #{version.updated_at.iso8601}"
end

archived = client.beta.agents.archive(agent.id)
puts "Archived at: #{archived.archived_at.iso8601}"
```

An agent gains a new version whenever an update changes it. `versions.list` combined with `auto_paging_each` walks through every one of them, and each item exposes `version` and `updated_at`. The `archive` call archives the agent and returns an object carrying `archived_at`. Both timestamps respond to `.iso8601`, which gives the notes a consistent format. Each call needs the agent ID as its first argument.